Where do the model name and the token limit go when a PDF request is part of a batch for Claude? They sit one level down in the entry, alongside `messages`, instead of at its top level. In Python's `client.messages.batches.create` call to the Message Batches API, the key that nests them is `params`, and its only sibling is the label `custom_id`. In this example `pdf_messages` is the list holding the user message with the PDF and the prompt:

```python
{
    "custom_id": "my-first-request",
    "params": {
        "model": "claude-opus-5-6",
        "max_tokens": 1024,
        "messages": pdf_messages,
    },
}
```